An account manager at a small agency is about to send a client a finished Instagram post for a new line of running socks. The folder holds several versions of the images, a licensed photo, and a caption saying the socks last longer. He wants everything checked before the client signs off.

Instagram Posts Skills - Automations.app, a plugin listed in the Claude marketplace on claude.com, has a skill for that stage: `instagram-feed-approval-handoff`. According to the listing, it validates an Instagram static-image or carousel posting package. The validation includes exact assets, captions, rights, accessibility, claim substantiation, account/format assumptions and human approval. In the manager's folder, the competing image versions raise the question of exact assets, the licensed photo is a rights matter, and the durability line calls for claim substantiation, meaning support for what the post asserts. The client's sign-off corresponds to human approval.